"I meet their procurement group on Thursday, and I still don't know who owns this company," says Priya, an account manager at a logistics firm who has just inherited a large customer.

Preparing for customer conversations is one of the uses that the Claude marketplace listing names for the D&B Hoovers connector, which brings D&B commercial intelligence into Claude. The listing gives seven uses: researching accounts, identifying decision makers, analyzing buying signals, mapping corporate hierarchies, uncovering industry and competitor insights, monitoring business changes and preparing for customer conversations.

Priya can use the connector in Claude to map the corporate hierarchy, which speaks to her ownership question, and then to identify decision makers before Thursday. After the meeting, monitoring business changes is the listed use that fits an account she will keep managing.